The Enterprise-Managed Authorization extension for the Model Context Protocol (MCP) introduces the organization's identity provider (IdP) as the authoritative decision-maker on access. The IdP controls which MCP servers employees can access and under what conditions they can do so. Whether a given employee is granted or denied access to an MCP server is decided by the IdP, based on organizational policy.